`useAutoModeDuringPlan` is a Claude Code permission setting that lets the auto mode classifier review shell commands while a session is in plan mode. Setting it to `false` gives you prompts instead:

```json
{
  "useAutoModeDuringPlan": false
}
```

The key goes in user settings (`~/.claude/settings.json`), local settings (`.claude/settings.local.json`) or managed settings deployed by an organization. The project file `.claude/settings.json` is outside its scope.